The minimum cacheable prompt length for prompt caching on Claude Opus 5 is 512 tokens. A prompt needs at least that many tokens before it can be cached, and the threshold is measured in tokens rather than in words or characters. A prompt of exactly 512 tokens meets the minimum, while one of 511 tokens falls short. The number is a property of Claude Opus 5, the legacy model with the Claude API ID `claude-opus-5`.